Code Mode, an experimental feature of Claude Code, became available on cloud providers according to an entry in Anthropic's claude.com changelog dated November 23, 2026. The entry, titled "Code Mode is now available on cloud providers," named four platforms: Amazon Bedrock, Google Cloud's Agent Platform, Microsoft Foundry, and Claude Platform on AWS. On each of them, the feature can be tried in Claude Code terminal sessions. In Code Mode, Claude combines related tool calls into one piece of JavaScript.